**Q: Skill submissions are piling up. Any way to make reviewing them consistent before they go org-wide?**

Anthropic recommends building a skill-audit skill. A Claude skill is a set of instructions for a specific task, and the task here is reviewing other skills: the audit skill runs your standard checks on each candidate. Run it before you approve a skill for distribution across the whole organization, and before you include a skill in a plugin, which is a package of skills and connectors distributed to specific teams or the entire org. Embedded credentials are a natural thing to check for, since skills should never contain API keys or other credentials and should use a connector when they need authenticated access.